The Wispr Flow integration for Claude has a summarize-and-extract capability, according to its Claude marketplace listing. With Wispr Flow connected, Claude can summarize meetings and pull out three kinds of content: action items, decisions and open questions. The listing says this works on any recording, and also on a series of meetings rather than only a single one.